A 401 error is what the Claude API returns when a C# application calls it with no credential. Setting `ApiKey` or `AuthToken` is one way to supply one, but it is optional. A developer who has signed in through the CLI, or who uses Workload Identity Federation, can rely on that source, because the Anthropic C# SDK's `AnthropicClient` can locate a credential there.